An on-call handbook at a video streaming service needs a copy-and-paste command that prints the current state of the company's Claude security controls from a terminal, with nothing to install beyond cURL.

The Security posture results endpoint of the Compliance API answers a plain `GET`:

```bash
curl --fail-with-body -sS \
  "https://api.anthropic.com/v1/compliance/organizations/{organization_id}/security_posture" \
  -H "x-api-key: $ANTHROPIC_COMPLIANCE_ACCESS_KEY" \
  -H "anthropic-version: 2026-10-21"
```

The handbook should spell out three things. The `{organization_id}` placeholder is replaced with the `uuid` of a linked organization from List organizations, for example `91012d09-e48b-438e-a489-1bebfd8fa6f9`. The `x-api-key` header carries a Compliance Access Key, which must cover that organization and hold `read:compliance_org_data` or `read:org_audit`. The `anthropic-version` header, set here to `2026-10-21`, is required, and dropping it returns 400. Nothing may be appended to the URL after a `?`, because any query parameter also returns 400.